An agency producer orders the same kind of product clip every week and is tired of typing approval each time. She asks how to let the job start without the extra round trip. The QuickDesign skill, in the anthropics/claude-plugins-community repository, normally has Claude print a plan summary (its Gate 1), wait for "go" and then proceed.

The skill allows Claude to drop that explicit wait in only two cases. One is when her original request contains `--yes`, `proceed`, `auto`, `--no-confirm` or similar wording. The other is when Claude Code is running in auto mode, where the plan must still be printed before the generation call. So she can put `--yes` in the request itself. Outside those two cases, Claude pauses after the plan until she answers.